Nimble is described in its Claude marketplace listing as SOC 2 compliant and built for production scale. These two statements are the listing's own claims about the product. Nimble is a connector on claude.com that provides AI agents with real-time web search and extraction, and it can be added to Claude from the same page.